**A 404 from the connector requests endpoint**

A `404` from the Claude API's `GET /v1/organizations/connector_requests` does not have to mean the path is wrong. The Connectors API is in beta for Claude Enterprise organizations, and its List Connector Requests endpoint answers as though it did not exist when the beta header is missing. The header is needed on each call, so a script that pages through results sends it every time. In curl, the required line is:

```bash
-H 'anthropic-beta: ce-connectors-2026-09-16'
```